Storing a prompt prefix for 5 minutes on Claude costs a premium of 25 percent over the base input token price, while reusing that prefix is far cheaper than sending it uncached. Reuse is generally billed at 10 percent of the base input price, with per-model exceptions, so a cost estimate needs the rate of the specific model in use. In prompt caching, the charge for storing is the cache write and the charge for reuse is the cache read.